A unit test at a smart-thermostat maker fails after a successful update to the networks allowed to reach Claude. The test sent `198.51.100.0/24`, `203.0.113.0/24` and `2001:db8::/48` in that order and expected the same order back.

Nothing was lost. The Claude Admin API's beta IP allowlist endpoint returns the new list sorted as text, which puts the IPv6 range in the middle:

```json
"ip_ranges": ["198.51.100.0/24", "2001:db8::/48", "203.0.113.0/24"]
```

The test should compare the ranges as sets. It should also expect a new `ip_ranges_version` in the response, the value that identifies the new list.

A case for half-saved lists is unnecessary, since `POST /v1/organizations/ip_allowlist` saves all of its changes or none of them. Checking the input is worthwhile: each range must be written in the allowlist's entry format.